Three outcomes are possible for a tool call when the Claude Managed Agents server does the judging: it executes the call if it considers it safe, denies it if the risk is high, and pauses it if it cannot decide. This is the recommended arrangement for the prebuilt toolset, with `always_ask` reserved for tools needing human review first. The behavior comes from the permission policy of type `auto`, placed in the toolset's `default_config`:

```yaml
default_config: {permission_policy: {type: auto}}
```